**Precedence order for duplicate MCP servers in Claude Code**

The precedence order determines which definition Claude Code uses when one Model Context Protocol (MCP) server is defined in several places. From highest to lowest:

1. Local scope
2. Project scope
3. User scope
4. Plugin-provided servers
5. claude.ai connectors

The last two change places in `claude -p`, Agent SDK and VS Code sessions, where claude.ai connectors rank above plugin-provided servers.